**Every launch-your-agent build ends with a cron schedule, doesn't it?**

No, only the recurring ones. The `launch-your-agent` Claude Code skill has four phases, and a scheduled deployment on Claude Managed Agents (a cron expression plus timezone) is the Phase 4 finale only when the use case is actually recurring. The CLAUDE.md in the anthropics/launch-your-agent repository states it directly: "don't schedule one-off or event-driven agents just to have a finale". An agent that does a job once, or one that responds to events, finishes the flow without being put on a schedule. The skill has no "recurring task" requirement.